# Decision guide: choosing the credential for a Compliance API request

Anthropic's Compliance API takes different credentials depending on the platform and the request. Work through these questions in order.

**Is the deployment Claude Platform on AWS or Claude Models on Google Cloud (Anthropic managed)?** Authenticate with the credentials of that platform rather than an API key.

**Is the request a flagged message read?** Send an access token for flagged messages instead of a key.

**Is it any other request?** Put a key in the `x-api-key` header. The prefix `sk-ant-api01-` marks a Compliance Access Key and `sk-ant-admin01-` marks a Console Admin API key, and those are the two types the API accepts.

```http
GET /v1/compliance/activities
x-api-key: sk-ant-api01-...
```

## If the request still fails

On most endpoints, a missing or wrong-type key produces HTTP 404 with the message `Not found` and nothing more. The meaning of a failure shifts with the endpoint:

- **Organization settings and Security posture.** `GET /v1/compliance/organizations/{organization_id}/settings` and `GET /v1/compliance/organizations/{organization_id}/security_posture` signal a missing or wrong-type key through 401 `authentication_error`, not through the bare 404.
- **Transparency log endpoints.** The key may be valid and the request may still return a bare `Not found`, because there may be no log readable by that key. The errors part of the transparency log guide covers this case.
- **One path among many.** When the header is present, the prefix is right and the other paths succeed, compare the failing path with the Compliance API reference. A path that does not exist returns the same bare 404.